**New to this, so maybe a silly worry: if I have Claude Code read an artifact a stranger wrote, and the page contains instructions of its own, what happens to them?**

Claude Code 2.1.265 improved exactly this case. When the Artifact tool reads an artifact that someone else wrote, the summary it produces treats the page as untrusted content. Instructions embedded in the page are flagged in the summary rather than relayed.

So a directive planted in another author's artifact is pointed out as an embedded instruction instead of being passed along. The improvement concerns the Artifact tool's read of artifacts written by someone other than you.